**We let users reopen old conversations. Some were saved with an async tool call still in progress. Is that a validation error on the Claude API?**

No, and that's why it is easy to miss. The Claude API never requires an async tool call to end, so an unfinished call is allowed. The trouble appears when you send that saved conversation again: the call's latest result still says `running`, and Claude might wait for a result that never arrives, because nothing on your side is working on the job anymore.

If you can still deliver the call's real outcome, send that. Otherwise, end the call with a `failed` result in `messages`, so that the reopened conversation no longer shows the work as running.